A `costUSD` figure depends on the price table behind it, and release 0.3.246 of the Claude Agent SDK for TypeScript began reporting that table for every model. The reported value is `'list'`, `'managed'` or `'unknown'`. An application that displays per-model costs can read it to see what each number was computed from. The field is `costBasis`, found at `modelUsage[*].costBasis`.